**Read-only code mounting**

A read-only mount gives a Claude Code or Agent SDK agent a code directory that it can analyze but not modify:

```bash
docker run -v /path/to/code:/workspace:ro agent-image
```

Read-only access doesn't protect secrets stored in the directory, because the agent can still read them. Exclude or sanitize sensitive files such as `.env` or private keys before mounting. Also consider copying only the source files that are needed, or applying `.dockerignore`-style filtering.